**Node.js support in the Anthropic SDK for TypeScript**

The Anthropic SDK for TypeScript (`@anthropic-ai/sdk`) supports Node.js 20 LTS or later. A second condition narrows that range: only non-EOL versions count, meaning Node.js releases that have not reached end of life. A version number of 20 or above is therefore not sufficient alone, since a release that has passed its end of life falls outside the SDK's support.